**Our Claude API wrapper sometimes sends `output_config.effort` set to the default and sometimes leaves it out entirely. A teammate says that inconsistency is costing us cache hits. Is she right?**

Not about that case. For prompt caching, sending the default effort explicitly is equivalent to omitting the field, so alternating between those two forms doesn't count as a change.

Her concern does apply to real changes in the value. Changing `output_config.effort` can invalidate the messages cache, and on some models it can invalidate the tool and system caches too. Check whether your wrapper ever moves between the default and a different effort level within a conversation, since that is the switch that can cost you cached content.